`allow_package_managers`, which opens package manager hosts to sandbox code in a `limited` Claude Managed Agents (beta) environment, has a recommended value of `false`. The exception is an environment whose `packages` setting lists packages, because that configuration requires `true`. For an agent that installs packages while it runs, keep the setting `false` and add only the registry hosts it needs to `allowed_hosts`.